**An old Graph token still in use after a configuration change**

On Claude Desktop on 3P versions earlier than 4.29.0, the local Microsoft 365 connector goes on using an already-issued Microsoft Graph token until its expiry, with no new sign-in, after an administrator switches the token type. Selecting **Disconnect** followed by **Connect** forces a fresh sign-in right away. From 4.29.0, users sign in again as part of the change. The new value covers tokens issued after the connector's next start. The setting involved is the entry's `continuousAccessEvaluation` field, which takes `enabled` or `disabled`.